**Telling a real grant from a homemade one**

Someone crafts a JWT with their own key and submits it to an authorization server that trusts a self-hosted Claude Managed Agents deployment. The request has to fail on its signature, whether the JWT poses as a grant or as a client assertion. Verification uses the key set trusted for the `iss` claim and allows `RS256`, `ES256`, `ES384`, or `ES512`. A real workload authorization grant also declares its type, following the Workload Authorization Grant draft specification, with the `typ` header value `oauth-wag+jwt`.